Enterprise-managed authorization, Claude's central authorization for MCP connectors, added support for three connectors when it became generally available: Datadog, Notion, and Slack. Anthropic's changelog summarized the release in one line: "Central authorization for MCP connectors leaves beta and adds support for Datadog, Notion, and Slack."